**What happens when an agent calls an unlisted host**

With the egress gateway turned on, an agent's command in a self-hosted Claude Managed Agents sandbox can reach only the hostnames in the server's `egress.allowed_hostnames` setting. If that setting contains just `api.github.com`, a download from any other host is refused by `cma-egress`, the gateway proxy that carries the sandboxes' internet traffic. To permit the host, add its exact public hostname and apply the change. Until then, the refusal arrives as a `403` error.